**Q: Do I have to build a custom image for the sandboxes in the Archil EDGAR quickstart?**

No. In the Archil EDGAR demo of anthropics/claude-quickstarts, sandboxes start from the stock `python:3.13` image and install the `ant` and `archil` CLIs at boot, which takes about 30s. The bootstrap script is in `sandboxes.py`. Archil publishes its client through an install script pinned by `ARCHIL_CLIENT_VERSION`, and the README says to vendor the binary for production.

`sandboxes.py` also wraps the Archil Python SDK in three helpers. One creates a sandbox. One runs a command to completion over the sandbox's process API, a websocket that streams stdout and stderr back while the command runs, reattaching if the connection drops. The third stops and deletes the sandbox.